**Q: I'm new to managing our Claude Enterprise org. Someone requested more usage credit spending and the answer is no. How do I turn it down through the API?**

Send a POST to the deny endpoint of the Claude Enterprise Admin API, currently in public beta for Enterprise organizations with usage credits enabled:

```
POST /v1/organizations/spend_limit_increase_requests/{spend_limit_increase_request_id}/deny
```

The path takes the ID of the member's pending request for a higher spend limit (their cap on usage credit spending), which starts with `slir_`. A successful call returns a SpendLimitIncreaseRequest in status `denied`. Your Admin API key must carry the `write:spend_limits` scope, because `read:spend_limits` covers only the GET endpoints. The organization's Primary Owner creates the key, and you pass it in the `x-api-key` header.